**`credential_read_only`: changes belong in claude.ai**

Updating or deleting a read-only Bundle credential through the Claude Tag API (beta, Claude Enterprise only) ends in `credential_read_only`, status `400`:

```text
the credential is read-only; it is changed in claude.ai
```

A related code, `credential_host_in_use` (`409`), appears when a read-only credential in the Bundle covers a host in your request's `allowed_hosts`. For that one, either leave the host out of the request or remove it from the read-only credential in claude.ai. Its ID is in `error.details.credential_id`.